**Code review: a deny list meant to freeze environments, vaults, and webhooks**

A pull request for Claude Platform on AWS, where AWS IAM actions with the `aws-external-anthropic` prefix authorize API routes, proposes denying these two patterns so that a principal can no longer write to environments, vaults, or webhooks:

```text
aws-external-anthropic:Create*
aws-external-anthropic:Delete*
```

**Comment 1: environments.** This blocks `CreateEnvironment` (`POST /v1/environments`) and `DeleteEnvironment` (`DELETE /v1/environments/{id}`). It misses `UpdateEnvironment` (`POST /v1/environments/{id}`) and `ArchiveEnvironment` (`POST /v1/environments/{id}/archive`), since archiving is not a `Delete*` action. `ProcessEnvironmentWork`, the action for self-hosted sandbox workers, escapes as well, and would keep escaping if `Update*` and `Archive*` were added. `ListEnvironments` (`GET /v1/environments`) is a read and can stay.

**Comment 2: vault credentials.** Writes to an individual credential are all `UpdateVault`. With this deny in place, the principal can still create one through `POST /v1/vaults/{id}/credentials` and remove one through `DELETE /v1/vaults/{id}/credentials/{id}`. Denying `Archive*` would not stop credential archiving either.

**Comment 3: webhooks.** `RotateWebhookSecret` falls outside `Create*`, `Update*`, and `Delete*`, so rotating a signing secret remains possible.

**Requested change.** Deny every write action by name, each with the `aws-external-anthropic:` prefix:

```text
CreateEnvironment
UpdateEnvironment
ArchiveEnvironment
DeleteEnvironment
ProcessEnvironmentWork
CreateVault
UpdateVault
ArchiveVault
DeleteVault
CreateWebhook
UpdateWebhook
DeleteWebhook
RotateWebhookSecret
```

The first five close the write routes under `/v1/environments`, the next four those under `/v1/vaults`, and the last four those under `/v1/webhooks`.